**Session denies written by `srt-win`**

`srt-win`, the Windows binary used by Anthropic Sandbox Runtime (srt, Windows support in alpha), writes a session's `denyRead` and `credentials.files` denies when it is handed them. Working from its record, it places each deny on every granted path the deny covers. These denies belong to the session and are released when it ends. They are not recorded with the profile read grant, the permission that lets sandboxed commands read parts of the user's profile. A read-denied file inside an `allowWrite` root is fine.